**Q: I'm making my first skill for Claude Code. Where do the settings go, and where do I put the actual instructions?**

Both go in one file, `SKILL.md`. The settings come first, as YAML frontmatter, which is a block of `field: value` lines between two `---` markers at the top of the file. Everything after the closing `---` is Markdown, and that Markdown holds the instructions for Claude.

```yaml
---
name: my-skill
description: What this skill does
---

Your skill instructions here...
```

Make sure the opening `---` is the very first line of the file. If anything comes before it, Claude Code reads the entire file as skill content, markers included.